Priya, a backend developer, keeps stopping her Claude Code session to check which model is running and how full the context window is. She wishes those details simply stayed on screen.

The Claude Code status line does this. It is a customizable bar at the bottom of Claude Code that runs any shell script you configure. Claude Code sends the script JSON session data on stdin, and whatever the script prints is what appears in the bar. The result is a persistent, at-a-glance view of anything she wants to track.

A small Bash script that uses `jq`, a command-line JSON parser she may need to install, shows the flow:

```bash
#!/bin/bash
input=$(cat)
MODEL=$(echo "$input" | jq -r '.model.display_name')
PCT=$(echo "$input" | jq -r '.context_window.used_percentage // 0' | cut -d. -f1)
echo "[$MODEL] ${PCT}% context"
```

She points the `command` of the `statusLine` setting at this script, with `type` set to `"command"`.